Halfway through the month, the owner of a tutoring business notices that her Quora campaign has spent much less than she expected. Her business partner has agreed to a fixed amount for the month, so advice that amounts to spending beyond it is of no use to her. The skill that fits is `quora-ads-bidding-pacing`, one of six in the Quora Ads Optimizer plugin made by Automations.app for Claude. It diagnoses Quora Ads bids, targets and pacing, pacing being the rate at which a budget is spent over time. It also keeps its recommendations within the approved budget. For her, the approved budget is the amount her partner agreed to, and the skill's recommendations on bids, targets and pacing stay inside it.